**We uninstalled self-hosted Claude Managed Agents from our Kubernetes cluster and the session disks are still there. Bug?**

Check the reclaim policy of the storage class behind those volumes. Each session keeps its `/workspace` files on a volume, and when the storage class's reclaim policy is `Retain`, the underlying disk and its files outlast any deletion. An uninstall is no exception.

The same holds for routine cleanup. Under `Retain`, the disk and files remain after the dispatcher deletes a volume because a session was archived or deleted or because `dispatcher.retentionDays` elapsed, and after you delete the owning Kubernetes object by hand.